**The Human Resources plugin is optional for review drafts**

The Human Resources plugin gives Claude Cowork a `/performance-review` skill as a starting point, but drafting performance reviews does not depend on it. If an admin manages plugins and this one is not available yet, a manager can skip the step of adding it. A plain prompt that asks Cowork to draft each engineer's review in the team's framework, with evidence linked, works without the plugin.